A bootstrap response can reach Claude Desktop and still have no effect at all, because the app is holding it until the user consents. The hold covers everything that the organization's bootstrap server returned, not a subset of keys. An administrator checking why settings are missing on a test device can recognize this state by the dialog on screen, which reads **Apply settings from your organization?**